Sight Reading, the Claude marketplace plugin for piano sight-reading exercises and lesson plans, puts a credit on what it produces. Its PDFs and its pages carry a SightTune credit, and they also mention SightTune's iPad app. A teacher who prints an exercise PDF from the plugin will therefore be handing out a document that has both the credit and the app mention on it.